A request that deletes a Plugin installation setting can skip the beta header, provided that it sends `anthropic-version`, for example:

```
anthropic-version: 2026-10-21
```

That header becomes mandatory whenever `anthropic-beta: ce-plugins-2026-09-01` is absent. Including the beta header is allowed too, since it is accepted though never required. These header rules belong to Remove Plugin Installation Setting, a Plugins API endpoint of the Claude API for Claude Enterprise organizations.